An architecture firm links Claude Enterprise to its drawing library with an MCP tunnel. The tunnel's certificate authority (CA) was lost months ago, and nobody recorded its fingerprint. During a token leak check, one certificate on the tunnel matches nothing on the engineer's list.

A CA without a record, old or new, accounts for one certificate only if all of these are true:

- A leftover-CA case applies: a replacement failed or is unfinished, or a CA was lost, and a proxy might still serve the old certificate; an install that has ever connected prints nothing or a fingerprint missing from **Certificates**; or you returned to the old CA.
- A running proxy might still serve that CA.
- You have no record of its fingerprint.

When all three hold, the Owner revokes no certificate on the tunnel, contacts the Anthropic account team, and still checks the tokens.